**Directory endpoints: contents and uses**

"Directory endpoints" names the part of the Claude Compliance API that exposes how a Claude Enterprise organization is structured. They return its linked organizations, the users in each, the roles defined on each, and its groups along with their members. Groups come in two kinds: role-based access control (RBAC) groups and groups provisioned through SCIM (System for Cross-domain Identity Management). Developers use this data to seed eDiscovery user lists, to build reporting dashboards, and to reconcile group membership against an external system of record.